An application that needs to know when a Claude Managed Agents resource has changed state does not have to keep an SSE (server-sent events) connection alive or ask the API over and over. It can expose an HTTPS endpoint and let Anthropic call it with a POST at the point of change. The feature that delivers these calls is Managed Agents webhooks.